**Is my advisor even being used? I enabled one in Claude Managed Agents, but my log of tool calls and outgoing thread messages never mentions it.**

That log can't tell you. An advisor consultation, where the session's primary thread asks a configured model for guidance mid-turn, emits no `agent.tool_use` event and no `agent.thread_message_sent` event. A filter on those two types stays empty whether or not the advisor was consulted.

Look at other events in the Managed Agents beta stream instead. A `session.thread_created` event with `agent_name` equal to `anthropic.advisor` marks a new consultation thread, and an `agent.thread_message_received` event with `from_agent_name` equal to `anthropic.advisor` delivers the advice to the primary thread.